The sandboxed Bash tool in Claude Code works per command, so parts of a session fall outside it. Other built-in tools, such as Read, Edit, and WebFetch, execute inside the Claude Code process and spawn no arbitrary code. What gates them is permission rules for a path or a domain. MCP servers, command hooks, and plugin monitors are a different case: each is a separate process, and it runs on the host without constraint from the Bash sandbox.